The `Anthropic` client in the Claude Cookbook Skills notebook (October 14, 2025) is built from values in a `.env` file, using the Anthropic Python SDK:

```python
import os
from pathlib import Path
from anthropic import Anthropic
from dotenv import load_dotenv

load_dotenv(Path.cwd().parent / ".env")
API_KEY = os.getenv("ANTHROPIC_API_KEY")
MODEL = os.getenv("ANTHROPIC_MODEL", "claude-sonnet-4-6")
client = Anthropic(api_key=API_KEY)
```

`load_dotenv` loads the file from the parent directory, and `os.getenv` reads the key and the model, which defaults to `claude-sonnet-4-6`. The client gets no beta headers at creation; they are added per request when Skills are used.